**Q: I started typing a chat with Claude on my phone, but now I need both hands for cooking. Do I have to open a new chat to talk to it out loud?**

No. Claude voice mode, the beta feature for spoken two-way conversations, works inside the conversation you already have open. You can move from text to voice and back again in the same chat, and the earlier context carries over, so Claude still knows what you typed before you started talking.

The reverse is handy too. If you are in the middle of a spoken exchange and need to give Claude something exact, such as a URL or a piece of code, switch to typing for that part and then go back to voice. Voice mode is available on all plans on Claude Mobile, Claude Desktop, and the web.